The same PDF link can work in a new Claude API conversation and fail in one that has collected scanned diagrams and earlier PDF uploads. Those files use up part of the PDF page and size limits, leaving less room for whatever the web fetch tool brings in. Dropping them from the conversation and fetching again may solve the problem. The failure shows up in the `web_fetch_tool_result` block as the error code `content_too_large`.